Fatima's arithmetic showed her Claude apps gateway replicas needing more Postgres connections than the database had left, so she cut each replica's pool sharply. Her company has spend limits on for Claude Code users, and the gateway log now shows:

```
spend check failed: spend precheck timed out
```

Lowering `store.max_connections` (five per replica by default) is one valid fix, but with spend limits on, the pool must stay large enough for each replica's load. Otherwise spend checks can time out waiting for a connection, and the gateway logs that message.

She has two other ways to make the total fit. She can raise the database's `max_connections`. She can also reduce replicas, either by running fewer or by having the orchestrator start fewer extras in a rolling update. Fatima raises the pool again and increases the database's `max_connections` to cover it.